`requires_action` is the reason on an idle event when a call waits on you in a Claude Managed Agents session with async tools (beta). The reason can appear twice in a row. Suppose a thread sits at `requires_action`, the server starts to run it again, and an `exhausted` error (a `session.error` event whose `retry_status` type is `exhausted`) comes from outside a model request. If a call still waits on you, the thread goes idle with `requires_action` again, and its scripts stay open.